# Before-you-ship checklist: an unattended Managed Agents workflow client

Use this list for a scheduled job, in Python or TypeScript, that follows dynamic workflow runs in a Claude Managed Agents (beta) session with no person watching.

**1. The stream opens before the task is sent.** In Python, the `user.message` goes out inside the `with client.beta.sessions.events.stream(session.id) as stream:` block, ahead of `for event in stream:`. In TypeScript, the `stream(session.id)` call is awaited first and `send` comes second.

**2. Calls marked `ask` have an answer.** A tool call that pauses for confirmation shows `evaluated_permission` as `ask`. A loop that handles only `"allow"` ignores it, and the call waits with no time limit. Add a branch for it that denies, because the job is unattended. Never approve all such calls, which would make `always_ask` behave as always allow.

**3. Two stop reasons have their own handling.** A `session.status_idle` with `budget_reached` or `retries_exhausted` (the agent gave up on an error) does not end the basic loop, which keeps waiting. Put the handling in the `session.status_idle` branch. After `retries_exhausted`, wait for the next idle if the session goes `running` again by itself. Otherwise send a `user.message` or read each run's result from its `workflow_run.status_ended`.

**4. A refused tool answer does not crash the job.** Once the server has archived the thread behind a custom tool call, a late `user.custom_tool_result` can be rejected with a 400. Wrap that send in `try`. Python catches it with `except anthropic.BadRequestError as error`, and TypeScript uses:

```typescript
} catch (error) {
  if (!(error instanceof Anthropic.BadRequestError)) throw error;
  console.log(`Answer to ${event.name} refused: ${error.message}`);
}
```

The message is logged, reading continues, and any other error type is rethrown.